The `new <slug>` subcommand of the matter-workspace skill in Anthropic's ai-governance-legal plugin (claude-for-legal repository) sets up three files in `matters/<slug>/` after its intake interview. It writes `matter.md`, seeds `history.md` with a single "Opened" entry and creates an empty `notes.md`. The skill tells Claude not to switch to the new matter automatically. Claude is to ask: "Want to switch to `<slug>` now? (`/ai-governance-legal:matter-workspace switch <slug>`)"